**Most of our teams now use Claude every day and I can't personally train everyone who asks. What does a nonprofit do at this stage?**

This is the point of Expansion, the fourth and final phase of a Claude for nonprofits rollout, which focuses on advanced use cases and impact. Run internal train the trainer programs so that expertise builds up inside your organization. Anthropic supports this with the Claude train the trainer program, a self-paced course. The other recommended action in Expansion is to identify new organizational functions that are interested in adopting Claude. The case studies hub is a second key resource for the phase.